**Do I need a new client object for each batch, or can I call `fetch_all()` twice? Asking about the async client Claude rewrote in the memory cookbook.**

You can reuse one object. The corrected Python `AsyncAPIClient` in the Claude Cookbook "Memory & context management with Claude Sonnet 4.6" (published May 22, 2025) keeps no shared mutable state, so calling `fetch_all()` multiple times is safe. Its constructor stores only `base_url`, and each call to `fetch_all()`, the method that requests a list of endpoints concurrently, returns its own results.

The caution applies to the original version that the model reviewed. That class kept `responses` and `error_count` on the instance, so a second call to `fetch_all()` would mix results with the first, and the state needed a manual reset between calls.